**`clear-addin-cache.sh`**

`clear-addin-cache.sh` is a macOS script in Anthropic's claude-for-msft-365-install plugin, and it has three modes. Called with no arguments, it lists. Given `--id <GUID>`, it performs a dry run. Given `--id <GUID> --apply`, it carries out the destructive operation. The plugin's `verify` skill shows all three against a sandbox directory `$S` that stands in for the home directory:

```bash
HOME=$S ./scripts/clear-addin-cache.sh                      # list
HOME=$S ./scripts/clear-addin-cache.sh --id <GUID>          # dry-run
HOME=$S ./scripts/clear-addin-cache.sh --id <GUID> --apply  # destructive
```